**Reference cards: Claude's web fetch tool on each platform**

Web fetch gives Claude the full content of a webpage or PDF. It is reached in two ways. In the Messages API, a `web_fetch` tool is added to the request's `tools`. In Managed Agents, it belongs to the agent toolset and is on by default once that toolset is added, without `max_uses`, `citations` or `cache_control`.

**Claude API.** Both the Messages API and Managed Agents offer web fetch, on all models.

**Claude Platform on AWS.** Availability matches the Claude API exactly: the Messages API and Managed Agents each provide the tool for every model.

**Claude Models on Google Cloud (Anthropic managed).** Web fetch can be used with all models here too, whether the application sends Messages API requests or runs Managed Agents.

**Microsoft Foundry, hosted on Anthropic.** Web fetch is available through the Messages API on all models. All tool versions are supported, so a request can name the latest, `web_fetch_20260318`.

**Microsoft Foundry, hosted on Azure.** Web fetch is available through the Messages API on all models, restricted to the basic version, `web_fetch_20250910`.

The cards sort into two groups by API. A developer building on Managed Agents has three platforms for web fetch: the Claude API, Claude Platform on AWS and Claude Models on Google Cloud (Anthropic managed). Microsoft Foundry lists the tool for the Messages API alone, under either kind of hosting. Within Foundry, the host determines the version, and only Anthropic-hosted deployments go beyond the basic tool.